**Block other accounts after a member signs in**, a switch in the Enterprise Admin Console, leaves certain accounts usable in Claude Desktop. Accounts in your organization stay allowed, and so do accounts in the organizations on your **Allowed organizations** list. An account in your organization may also belong to a second organization with the same switch on. Where that account uses Claude Desktop, the second organization and the organizations on its list remain allowed too.